The office manager of a dental practice keeps a list of the document chores that fill her week: sending forms out for signing, checking on requests already sent, withdrawing the ones sent in error, uploading files, and turning plain notes into PDFs. She wonders whether a single Claude add-on covers the whole list.

The Lumin extension for Claude describes that range of work. Its listing in the Claude marketplace names five capabilities: accessing user profiles, browsing workspaces, managing signature requests from start to finish, uploading documents on demand, and converting Markdown into PDFs. Managing a signature request covers sending it, retrieving it or canceling it, which accounts for the first three chores on her list. For the last chore, Lumin's conversion starts from Markdown, so her notes would need to be written in that plain-text format.